**Question:** Our admin enabled the Compliance API in our standalone Claude Console org, so I expected the chat and file endpoints to open up. Where do I generate the key for them?

**Answer:** You can't generate one, even with the Compliance API enabled. The content endpoints require scopes such as `read:compliance_user_data`, which only a Compliance Access Key created in claude.ai can carry. A standalone Claude Console organization, meaning one with no parent organization, cannot create a Compliance Access Key, so those endpoints aren't available to it. The Activity Feed is still within reach. An organization admin can create a Console Admin API key in Claude Console, and it carries `read:compliance_activities` if it's created while the Compliance API is enabled.